Can a request to Claude Opus 5.6 include a turn that the developer wrote in Claude's voice, even though that model rejects prefills? It can, as long as the turn isn't the final item. This `ant` CLI request to the Messages API puts a hand-written "Hello!" between two `user` turns:

```bash
ant messages create <<'YAML'
model: claude-opus-5-6
max_tokens: 1024
messages:
  - role: user
    content: Hello, Claude
  - role: assistant
    content: Hello!
  - role: user
    content: Can you describe LLMs to me?
YAML
```

The hand-written turn is an ordinary `assistant` message. It would become a prefill, text for the model to continue, only if nothing came after it in `messages`.